Whether users would recommend a tool, how difficult they rate their tasks, and Net Promoter Scores together show the user experience of an AI pilot, and they make up its satisfaction scores. Outcomes like spotting safety signals earlier, better recruitment and retention in trials, shorter discovery timelines and submissions of higher quality belong to a separate dimension, scientific and regulatory impact. Both are among the five metric dimensions in Anthropic's Enterprise AI Transformation Guide for Life Sciences.